A teacher who asks for tiered versions of a lesson should receive every finished document together, without waiting across several exchanges. The timing depends on an earlier choice: picking the full set starts the build right away, while picking a draft delays it until the turn when approval is given. Anthropic's `k12-lesson-differentiation` skill, in the anthropics/k12-teacher-skills repository, sets this rule for its one-turn Step 5, named Output.